**Q: I don't think of my app as "multi-model." When would the cross-model rules for Claude's `thinking` blocks ever apply to me?**

They apply whenever one Claude API conversation reaches more than one model, and three ordinary designs do that. One is cost routing, where easy turns go to a cheaper model. Another is a fallback that takes over when the primary model is unavailable. The third is an upgrade, where a conversation that began on one model continues on a newer one. In each case the replayed `thinking` blocks meet the model check, which asks whether the current model reads blocks from the model that produced them. As of 2026-09-03 the request succeeds regardless, and any block that the current model cannot read is dropped from that call.